A plant controller sees 71% printed on a machine in the floor map and asks whether the drawing did its own arithmetic, which might disagree with the table underneath.

It did not. The `daily-production-report` skill in the Claude for Manufacturing plugin tells Claude to "Compute nothing new" for the floor schematic. The schematic is a view of figures the report already calculated. For each machine whose mapping to an asset is `confirmed`, the skill reads that machine's row from the report's figures block: OEE (overall equipment effectiveness), availability, performance, quality, downtime minutes and the start time of any open outage.

The drawing itself is inline SVG built in code, with those numbers baked in. Its canvas proportions come from the `canvas_aspect` value. Every number the controller sees on the map is therefore a row of the figures block, placed where the machine stands.